Grading keeps going wrong for Tomás, a data engineer testing whether a model can answer questions through his company's repository tools. His question asks for every repository whose primary language is Python, and he recorded the answer as `repo1, repo2, repo3, data-pipeline, ml-tools`.

According to the MCP Server Evaluation Guide in Anthropic's mcp-builder skill, a question like this is poor because its answer is a list. A model can return the items in any order, and it might format them as a JSON array, separate them with commas, or put each on its own line. Any of those makes the answer hard to check by direct string comparison. The guide recommends asking for a specific aggregate, such as a count, or a superlative, such as the repository with the most stars. Tomás can ask how many Python repositories exist, or which one has the most stars.